A podcast network's developer writes a loop that edits every set of tools that Claude uses in Slack, on the assumption that anything listed by the API can also be edited by it.

The assumption is wrong for Claude Tag Bundles. A Bundle is a named set of access with optional instructions for Claude. The Claude Tag API, in beta for Claude Enterprise organizations only, can change parts of a Bundle, including instructions, GitHub repositories, plugins, credentials, and allowed and blocked domains. Some Bundles, however, are off limits to the API. Their contents must be edited in claude.ai.

The loop should leave those Bundles out and hand them to someone who makes the edit in claude.ai. The reference page Claude Tag Bundle rules and limits is where to look up the Bundles that can't be changed.